No public type exists to match a Claude API permission error or invalid request in the beta Swift package Claude for Foundation Models (iOS, macOS, visionOS, watchOS 27), unless the package maps the error to Apple's `LanguageModelError`. Such errors fall through to the untyped `catch`, as transport errors do, and their message is read from `localizedDescription`. Failed authentication can be matched by name, since it uses `ClaudeError`: `.missingCredential` generally, `.attestationFailed` under App Attest.

```swift
do {
  let response = try await session.respond(to: prompt)
  print(response.content)
} catch {
  print(error.localizedDescription) // the API's error message
}
```